**Q: I'm the project lead. If Claude Tag writes our weekly status, does it go straight to the people I report to?**

In this workflow the digest goes to your team's channel first, as a draft. Claude Tag's weekly routine, the scheduled task that gathers the week's threads and tracker items, posts there so the team can review it. Anyone on the team can reply to correct it, not only the person who set up the routine. Forwarding it on is your step as project lead. Before you do, open the ticket behind anything the digest lists as still open and confirm its state.